Listing channels, posting to a channel or direct message (DM), and replying in threads are common jobs for a Zoom chat integration that works at the user level. In Anthropic's knowledge-work-plugins GitHub repository, the partner-built Zoom plugin for Claude groups these three under "Typical needs" in its team-chat skill's API reference, and the API it names for them is the Zoom Team Chat API.